A developer at a language-learning service reads conversation transcripts from the company's S3 bucket and would like them to last 90 days for a quarterly quality report.

The Enterprise Frontier Safeguards (EFS) CloudFormation template doesn't allow that number. `TranscriptsExpiryDays`, which sets when objects under `transcripts/` expire, takes a whole number from 1 to 28. Its default is 28, and it should stay there unless Anthropic supplies a different number.

The same setting governs review summaries under `review-summaries/`: a summary expires after that many days, or after `ReviewExpiryDays` (the lifetime of review files) when that is shorter. Expiry turns a transcript or summary into a noncurrent version, which itself expires 3 days later. S3 rounds each step up to the following midnight UTC and removes expired objects in the background, so a file may linger slightly past those dates.